**The Instructions part of the SKILL.md template**

Under `## Instructions`, the SKILL.md template recommended in Anthropic's "The Complete Guide to Building Skills for Claude" breaks a skill's work into numbered steps. SKILL.md is a skill's main file. The sample step has a heading, a clear explanation of what happens, an example command in a bash code block, and an "Expected output" line that describes success. More steps are added as needed.

````markdown
## Instructions

### Step 1: [First Major Step]
Clear explanation of what happens.

Example:
```bash
python scripts/fetch_data.py --project-id PROJECT_ID
```
Expected output: [describe what success looks like]
````